**What formats does the Claude IP allowlist accept? I assumed it was IPv4 only, and I'd like to enter whole subnets.**

Both IPv4 and IPv6 work, and so do subnets. In IP allowlisting, currently in beta, an entry is either one address or a CIDR range (an address followed by a slash and a prefix length). Valid examples:

```
203.0.113.5
203.0.113.0/24
2001:db8::/32
```

Range width has a ceiling. The broadest IPv4 range allowed is `/8`, and the broadest IPv6 range is `/32`. A smaller prefix number means a wider range, so an IPv4 `/7` or an IPv6 `/31` is too broad.